Which signature should a verifier expect on an ID token from signing in with Claude? The discovery document advertises two values under `id_token_signing_alg_values_supported`, and the OpenID Connect standard would suggest RS256 as the default. This beta feature deviates on that point: an app whose setting hasn't been changed in the Claude Console receives tokens signed with ES256. Accept only the algorithm that the app is set to, except while a switch is under way.